**Server-Sent Events and follow-up suggestions for browser users of the TypeScript Claude Agent SDK**

Browser consumers of the Claude Agent SDK for TypeScript who prefer Server-Sent Events over the `websocket` option got that choice in release 0.3.169, through the `sse` option (typed `SSEOptions`) on `BrowserQueryOptions`. Follow-up suggestions from the remote CLI are opt-in, and the way to opt in arrived in release 0.3.193: the Browser SDK's `query()` gained an option named `promptSuggestions`.